# Review: a teammate's cleanup notes for Claude Code `/ship`

A teammate on Linux drafted these shell commands for times when `/ship`, the Claude Code command that opens a pull request, commits or pushes nothing:

```bash
git stash push -u -- .env          # A
git stash push -u -- .bashrc       # B
git switch -c fix-login            # C
git stash push -u -- password.txt  # D: already in unpushed commits
```

**A: keep, with a condition.** `/ship` reads each changed file's name, and `.env` triggers `By its name, this file may hold secrets` (or `By their names, these files may hold secrets`). Stashing is right when the file holds a secret. When it holds none, commit the work yourself on a non-default branch.

**B: remove.** An empty `.bashrc` or `.gitconfig` that you didn't create belongs to the Claude Code sandbox on Linux and WSL2, which needs it until the sandboxed command ends. Don't stash, commit, or delete it before then. Wait, or stop the command, for example from `/tasks`, and the sandbox removes it. Manual removal is for files that remain after every sandboxed command has ended.

**C: keep.** This answers `you're on the default branch, which /ship never pushes` by moving your commits to a new branch.

**D: replace.** With a pull request already open, a terminal session can print `Nothing pushed` or `Nothing committed or pushed` with a sentence about unpushed commits. A file named like `password.txt` in those commits is one cause. No watch (Claude's ongoing work on the pull request) starts, and a running watch on that pull request in this session ends. Run the message's `git push` line if the commits should go up. If not, take the file out of every unpushed commit. Then run `/ship` again.